**Clearing the old Claude Science app and its data off Linux or WSL**

Removing both the retired Claude Science desktop app and its data from Linux calls for a set order. Add your work to Claude at claude.ai/move-claude-science first, because deleting the data folder removes projects, artifacts, conversation history, environments and settings. Then shut the app down, delete its command, and finally delete the `~/.claude-science` folder.

```bash
claude-science stop
rm ~/.local/bin/claude-science
```

If the command isn't at that path, `command -v claude-science` locates it. People running the Linux version under Windows Subsystem for Linux (WSL) type these commands in the Ubuntu terminal. A fresh copy can't be downloaded afterward.